**What to hand the network team for Claude Desktop on 3P**

When Claude Desktop is deployed with a third-party inference provider, the people who run the firewall or network have a file of their own to receive. The in-app configuration window computes the network egress allowlist for the settings entered, and its **Export** menu includes an artifact meant for that team. It is a `.txt` file, listed as Firewall allowlist.